**I figured each tool call to Claude would cost about the same input, since only the newest result is new. Why does mine keep climbing?**

Without compaction, the entire conversation history, including all earlier tool results, goes to Claude on every turn. Each turn adds more tokens to that input, so per-turn input grows linearly, which drives up consumption and can reach context limits quickly. In the Claude Cookbook baseline of November 24, 2025, using `claude-sonnet-4-6` and the Anthropic Python SDK's beta tool runner, input rose from 1,537 tokens on turn 1 to 9,475 on turn 37.

Compaction replaces the history with a summary. The SDK offers it through the `compaction_control` parameter, which is useful with older models or a cheaper summarization model. For Opus 4.6, server-side compaction is recommended instead.